A game studio's tools programmer likes the answers his Opus agent gives but wants them to arrive sooner, without moving to a different model family.

Claude Managed Agents offers fast mode for this. According to the launch-your-agent skill's API reference, it is turned on by passing the agent's model as an object with a `speed` field:

```json
{"id":"claude-opus-5-5","speed":"fast"}
```

Fast mode works only on Opus 5.5, Opus 5 and Opus 4.8, so he should confirm that his agent uses one of those three.

The same object form accepts two more settings. `effort` ranges from `low` to `max`. `inference_geo` takes `"us"` or `"global"` and applies to Claude 4.6 and later models. All three settings go inside the model object next to `id`.